`analyzing-change-impact` is a component of Quality Supervisor, the Claude marketplace plugin for Qase. According to the listing, it analyzes what a feature branch changes and produces two things: a QA-facing impact analysis and a regression/new checklist. Both are grounded in the project's existing Qase cases. It is meant to be used when the user asks for an impact analysis.